**The Projects folder in a Claude Desktop on 3P export**

The **Projects** folder of the user's Claude files folder, `~/Claude/Projects` by default, determines which project files an export from Claude Desktop on third-party (3P) includes. The export takes the files of each project's folder directly inside it. If the user chose several folders there for one project, only the first is exported. Files that the user added under **Files** are included too, as are the folders there that **Merge into existing** added. Claude Desktop 20.24353.0 or later also covers project folders in a `Claude/Projects` folder that the app created inside an allowed folder.